**Sender-constrained tokens for an MCP connection**

Tokens issued for an MCP server can be sender-constrained using DPoP, defined in RFC 9449, when connecting with the MCP Inspector's experimental `mcpdo` client. This holds under enterprise-managed authorization as well. Servers listed in the catalog can have it turned on by `oauth.dpop: true` in their entry. An ad-hoc target has no entry to hold that setting, so a command-line flag is its only option, and that flag is `--dpop`:

```bash
mcpdo connect https://example.com/mcp --dpop
```